After two long weekends of asking an AI tool to fix one page after another, a freelance translator has a portfolio site that is barely acceptable. She wonders whether other people hit the same wall, and whether a widely used alternative exists.

Her experience matches a group of users described in Anthropic's case study of Rocket (Rocket.new), a website generator built on Claude. According to the case study, users who had spent 10 or more hours iterating with other AI tools to get a passable result found they could get there in a single prompt on Rocket. Rocket is designed to produce a complete multi-page site from one natural language description instead of relying on repeated refinement.

On adoption, the case study reported that more than a million users had built websites on the Rocket platform at the time it was written.